Priya set up the iMessage plugin for Claude Code on her Mac and is waiting for a pairing code like the one a colleague got from his Telegram bot. None comes, and she also wants her co-founder to be able to text Claude.

The iMessage plugin is a Claude Code channel, a research preview feature that pushes messages into a running session, and it requires macOS. It doesn't use the pairing that Telegram and Discord use. When Priya texts herself, the message bypasses the sender allowlist automatically, so she has nothing to pair. Other contacts are added by handle in the Claude Code session:

```
/imessage:access allow +15551234567
```

A handle is a phone number in `+country` format or an Apple ID email such as `user@example.com`. Until she adds her co-founder this way, only her own messages pass through.